**`claude plugin test` as a setup check**

Run in the shell from a directory that holds no mod, `claude plugin test` tells you whether your Claude Code setup lets mods load at all:

```bash
claude plugin test
```

No session and no installed mod are needed. Output that includes `no hooks module to load` means mods can load and the command simply found none to test in that directory. The check has a blind spot: it doesn't report `allowManagedModsOnly`, an organization setting that permits only the organization's own mods. Under that setting, Claude Code refuses a mod you install.